Up to 30 days is the retention period for data in the Claude API's code execution sandbox containers, and it covers execution artifacts and outputs. That period also applies when Claude writes code that calls a developer's tools, because such code runs in those very containers on the code execution infrastructure. The feature in question is programmatic tool calling.